**First connection with `sshHostProgramsPreinstalled` on**

`sshHostProgramsPreinstalled` changes what happens the first time a device connects to a prepared SSH host, one where the remote server and Claude Code are already installed. On that connection, Claude Desktop ends the remote server that it had earlier started from the home directory, along with the work running under that server. Any turn still in progress is cut off. The conversation remains usable, and the user can resume it afterward.